**Using a corporate proxy for sandboxed Claude Code commands**

On a network that uses a corporate proxy, shell commands running in Claude Code's Bash sandbox can send their traffic through it without losing domain filtering. Each host is first checked by the sandbox network proxy against the domains you allow and deny, and traffic that passes is forwarded to the corporate proxy. To get this behavior, put the corporate proxy's address, written as an `http://` or `https://` URL, in the environment variable `HTTP_PROXY` or `HTTPS_PROXY`.

```
HTTP_PROXY=https://proxy.example.com:8443
```